**Q: I've worked with Bedrock for years. With Claude via AWS AI Factories, is Claude still served through Amazon Bedrock, only with inference happening locally?**

That's correct. In Claude via AWS AI Factories, announced by Anthropic on Dec 2, 2026, Claude is served through Amazon Bedrock inside the AWS AI Factory, which is the dedicated deployment that AWS builds and operates in the customer's facility. Inference, the step in which the model processes an input and generates an output, runs entirely on AI infrastructure in the customer's own data center. Because all of the inference takes place there, inputs and outputs stay on premises. The offering is available to enterprises in approved geographies.